A startup founder receives a short review of her team's new sensor design and wants to tell her board that the idea has been cleared for a patent. The first lines of the review say otherwise.

The review came from the `invention-intake` skill in Anthropic's ip-legal plugin, part of the anthropics/claude-for-legal repository. The skill describes its own output as "a first-pass screen by a non-specialist, not a patentability opinion." It instructs Claude to say this at the top of every output, with the words "Do not drop it, do not soften it."

The statement reflects real limits on the work. The skill does not run a prior-art search, does not assess what is in the art, and does not construct claims. A prior-art search is a separate step, so the founder can report only the result of an initial screen.